How can a team confirm that an Access Transparency event committed to Anthropic's log weeks ago is still there and still unchanged? It checks Merkle proofs against signed checkpoints obtained from Anthropic's Compliance API, and a removal or edit made after the commit causes that verification to fail. The Claude Platform feature that supplies this material is the Access Transparency transparency log. Because the log is a beta, code written against it should expect that endpoint details and response formats may shift.